Priya maintains an internal research assistant that plans its own steps and calls several services. Three teams want to reach it from three different Model Context Protocol (MCP) clients, and each team has started writing its own glue code. She wants to know whether anyone in the MCP community is working on a shared way for clients to interact with systems like hers.

The group she is looking for is the MCP Agents Interest Group, also called the Agents IG. It is a Model Context Protocol community group, and its group type is Interest Group. Its mission is to make interactions with agent-backed systems interoperable over MCP. Priya's assistant is an agent-backed system, so her problem matches that mission. She can follow the group in the Discord channel `#agents-wg` and find its meetings at meet.modelcontextprotocol.io.